# MCP servers in Claude Code 2.1.323: client, sign-in and approval

Claude Code connects to MCP servers through a built-in MCP client. Three stages of that connection changed in version 2.1.323, released on November 12, 2026.

## The client

The v1 MCP client was removed. The environment setting `MCP_SDK_GENERATION=v1` was kept, with a new meaning: it now starts the v2 client in a compatibility mode, which uses the earlier handshake and relaxed OAuth sign-in checks. A team that sets the variable on this version is running v2 code, whatever the value suggests.

## Finishing a sign-in

Claude has a tool for completing a sign-in to an MCP server. The release made that tool ask the user for confirmation, and the bypass and auto permission modes were not exempted. Some situations leave nobody to ask, `dontAsk` mode being one example. There, the sign-in is done with the `/mcp` command.

## Approving project servers

A project lists its MCP servers in `.mcp.json`, and Claude Code keeps approval entries for them. Version 2.1.323 changed these approvals to match the server's exact name. An entry that spells the name differently no longer counts, and the user is asked again.

## Check your understanding

1. A session in auto mode pauses during an MCP sign-in. Is this a fault? No. Since 2.1.323 the sign-in tool asks even in auto mode.
2. An approved project server prompts again after the update. What should be compared? The spelling in the approval entry against the server's exact name in `.mcp.json`.